**Some Python samples pass `agent` as a string when starting a Claude Managed Agents session, and others pass a dict. Which one is wrong?**

Neither. `client.beta.sessions.create`, in the SDK's beta namespace, accepts both forms. The plain form is just the ID, and the dict form also carries the agent's version:

```python
# Plain ID
session = client.beta.sessions.create(
    agent=agent.id,
    environment_id=environment.id,
    async_tools={"type": "enabled"},
)

# Dict with the version
session = client.beta.sessions.create(
    agent={"type": "agent", "id": agent.id, "version": agent.version},
    environment_id=environment.id,
    async_tools={"type": "enabled"},
)
```

Both calls also pass `environment_id` and `async_tools={"type": "enabled"}`. Either way the agent must already exist. Agents are persistent and versioned, so create one during setup, store its ID, and keep `agents.create` out of the request path.